**Why "respond with only JSON" is not enough for a grader**

Telling a Claude judge in prose to "respond with only JSON" leaves the eval script exposed to a common failure: the judge's explanation contains unescaped quote marks and the text no longer parses. This happens often enough to affect an eval. Supplying a JSON schema for the score and explanation avoids it, giving a deterministic parse whenever the call finishes with `stop_reason` equal to `end_turn`. The Claude API feature for this is structured outputs, and the schema goes in `output_config.format`.